An oncologist plans a closely watched study of about two hundred patients to learn whether a drug works for their disease and what side effects appear early. He wants to check which stage of testing that describes.

A footnote in the clinical trial protocol template of Anthropic's anthropics/healthcare repository, part of the clinical-trial-protocol skill, quotes the federal regulation 21 CFR 312.21. Under that regulation, Phase 2 includes the controlled clinical studies conducted to evaluate a drug's effectiveness for a particular indication or indications in patients with the disease or condition under study. They also determine the common short-term side effects and risks associated with the drug.

The regulation calls these studies typically well controlled, closely monitored and conducted in a relatively small number of patients, "usually involving no more than several hundred subjects." His plan resembles that description.